Between three and five items are singled out as deciding how a stock responds to quarterly results when Claude prepares a preview. An item may be a narrative shift involving strategic changes, M&A or restructuring. It may be a piece of guidance together with what buy-side investors expect to hear about it, or a metric set against consensus or the whisper number drawn from buy-side surveys, with a reason it matters. Anthropic's earnings-preview skill, in the anthropics/financial-services GitHub repository, calls this short list the catalyst checklist.